Ravi finds the Model Context Protocol (MCP) project's rules confusing. He has seen that AI-assisted code is encouraged, yet AI-written replies can get a person banned, and he wants a way to tell which side a given activity falls on.

The MCP AI Contribution Policy explains the principle behind its prohibitions: they concern taking part in conversations. The project holds that everyone benefits from engaging with and learning from humans where it matters most, and it does not want AI used in direct human-to-human communication. That principle covers the prohibited uses, which are unedited verbose AI issues, AI messages in the contributor Discord server, AI comments or replies, and AI multimedia. Ravi may use an agent for a bug fix if he discloses it. When he answers a reviewer or joins a discussion, he writes the words himself.